**What `auth.claude.com` needs to start a Linked billing approval**

Before a customer can approve your app, `auth.claude.com` needs these details:

- **Your app:** `client_id`, `client_assertion` (a JWT), and `client_assertion_type` set to `"urn:ietf:params:oauth:client-assertion-type:jwt-bearer"`.
- **The customer and access:** `user_profile_id` and `scope`.
- **The return trip:** `response_type` set to `"code"`, your registered `redirect_uri`, and `state`.
- **PKCE:** `code_challenge`, derived from your random code verifier, and `code_challenge_method` set to `"S256"`.
- **The request's kind:** `connection_type` and `connection_auth_target`.

Together these fields form the JSON body of the pushed authorization request in Linked billing, a beta feature of Claude Platform OAuth.